**Q: Our Claude coding agent works on tasks that run for many steps. A colleague says dropping effort is basically free savings. True?**

For long-horizon coding it is a real tradeoff. Effort (`output_config.effort`, on Claude models that expose it) controls thinking and tool-call depth, and long coding tasks respond to it. In Anthropic's published runs, every step down in effort cost a few points of pass rate, in the single digits, in exchange for a substantially lower cost per task. The top of the range was a poor deal: the highest settings added little while multiplying the cost several times over. Your colleague may be thinking of research and knowledge work, where the curves were nearly flat. Run each level against your eval and decide how many points the saving is worth.